**Q: Our draft NDA says anything disclosed orally has to be marked confidential in writing within 30 days. I believe triage-nda regards that as normal. Correct?**

Correct. The triage-nda skill in Anthropic's Legal plugin (repository anthropics/knowledge-work-plugins) treats written marking within 30 days of oral disclosure as standard. A marking requirement is a rule that information must be labeled as confidential, and the skill reviews it as part of screening the NDA's definition of confidential information. The check is conditional: if marking is required, the skill asks whether the requirement is workable. As with everything the skill produces, qualified legal professionals should review the result before you rely on it.